A vice president of engineering is drafting an AI policy and considers capping each developer's usage and mandating one approved tool. Ramp took another path. In Office Hours, Boris Cherny of Anthropic asked how Ramp creates a culture where engineers feel empowered to find a bottleneck and break it down. Ramp CTO Rahul Sengottuvelu credited the culture the company has built: one of experimentation, of building something that maybe didn't pan out, "and that's okay." People try something and move quickly.

He named one practice as helpful. All of Ramp's engineers have had free access to all the tools, and Ramp does not really like to impose a certain token budget or tool budget, or to tell people they should use this thing or that thing. In general, he said, "it becomes a lot easier to speak the same language."